**Heartbeats in Zoom RTMS**

The heartbeat in Zoom Realtime Media Streams (RTMS) is a mandatory keep-alive exchange, according to the zoom-rtms skill in the partner-built Zoom Plugin. On the signaling connection, which is the control WebSocket, the client receives msg_type 12 and must respond with msg_type 13. The media connection, which carries the stream data, follows the same pattern. The skill warns that failure to respond means the connection is closed.